Size and format, not sequence, mainly determine pharmacokinetics (PK) at miniprotein scale, according to the caveat wording that Claude uses in dossiers on designed binders. For that reason such a dossier offers a format note and predicts no PK beyond it. The position is set out in the honest-limits language of binder-gauntlet, a skill for designing and checking de novo miniprotein binders in Anthropic's life-sciences GitHub repository.